**How does Claude Cowork get into Slack and Google Drive for deck research, and where do I tell it to begin?**

Both Slack and Google Drive are hooked up through connectors. Local files are handled separately: you give Claude access to them in Claude Desktop. Live dashboards such as Looker and Delighted are a third route, read through Claude in Chrome.

For the starting point, you can aim Claude at a Slack channel, a Drive folder or an email thread. Claude Cowork works outward from whichever one you choose and pulls context from each source it finds along the way. The workflow requires at least one connected source among Slack, Google Drive and email.